A university's IT group keeps one Anthropic workspace for each department and runs a morning health check that sends a test message to the Claude API in all of them. The developer has been copying the same login configuration once for every department.

Workload Identity Federation, which exchanges the job's identity-provider JWT for a short-lived Anthropic token, can cover this with one federation rule. Setting the boolean `applies_to_all_workspaces` to `true` enables the rule in every workspace of the organization instead of naming one:

```json
{
  "name": "morning-health-check",
  "applies_to_all_workspaces": true
}
```

Creating a rule requires either this field or `workspace_id`. The choice of workspace then moves to exchange time: for a rule enabled for all workspaces, the `POST /v1/oauth/token` request must include the `workspace_id` (`wrkspc_...`) that the minted token is scoped to.